SEP-2085, created on 2025-12-05, gives the Core Maintainers of the Model Context Protocol (MCP) project fallback authority: if all Lead Maintainers depart, they have clear authority to select new leadership, which prevents a governance vacuum. The SEP explains the reasoning behind two related numbers. The 30-day requirement for appointing a successor makes succession happen promptly while still leaving adequate time for deliberation. The two-thirds vote by which the project operates in the interim ensures that major decisions during the transition have broad support.